**The server side of the Chat SDK × Claude Managed Agents quickstart**

The `managed-agents/chat-sdk` project in the anthropics/claude-quickstarts repository is a browser chat with a research analyst. Each conversation corresponds to one persistent session on Claude Managed Agents, Anthropic's server-side agent service. Four files in `src/` cover its hosting, API, chat handling and connection to the agent.

Hosting on a local machine is the job of `src/main.ts`. This is the Node host, and a single process serves both the chat page and the API core. By default it listens on port `3000` and binds to `127.0.0.1`.

The API core itself is kept apart, in `src/app.ts`. It is platform-neutral, written as one Hono app, and it offers four routes:

- `/api/chat`
- `/api/sessions`
- `/api/history`
- `/api/activity`

Chat handling lives in `src/bot.ts`. That file creates the instance of Vercel's Chat SDK, a chat layer with one type-safe handler and adapters for different platforms. It also contains the web adapter this demo uses, the message handler, and `getUser`, the function that forms the app's auth boundary. The demo `getUser` trusts every caller, which is why the default bind is loopback.

Between the chat surface and Managed Agents sits `src/managed-agents.ts`, the bridge. Three things are implemented there: the turn loop, the token previews, and the session ownership check. Token previews (`event_deltas`) let a reply stream token by token. They are gated per organization while the 2026-07-01 Managed Agents update rolls out; without the gate everything still works, and replies arrive whole.